**When the Files API fits**

The Files API, the file storage part of the Claude API, suits apps that send one unchanging file in many requests while only the question varies. Typical cases are an employee handbook PDF or a long product manual that an app would otherwise send as base64 with each question. After one upload, the app sends a short file ID instead. The smaller request reaches the API faster and stays under the API's limit on request size. The saving is in size only: the file counts as input tokens in every request.